**I installed the GitHub App on my personal GitHub account. Can I now add my own repos to a Claude Tag Bundle?**

No. Repository entries added to a Bundle must be in a connected GitHub organization, and a personal account doesn't qualify as one. A suspended GitHub App installation doesn't qualify either. For an organization that does count, the scope of the installation sets the reach: on github.com and on a GitHub Enterprise host alike, the GitHub App reaches the repositories that its installation covers. So if a repository in a valid organization is refused, check whether the installation includes it. The Claude Tag API is in beta and restricted to Claude Enterprise organizations.